An outdoor wedding planner's chat tool has a forecast function on its backend. The developer's workaround has been to tell Claude in prose to write out a city name whenever it needs weather, then search the reply for it.

A tool definition in the Claude Messages API fits this need. Each entry in the request's `tools` array describes one function with three fields: `name` identifies it, `description` says what it does, and `input_schema` is a JSON Schema for its input.

```json
{
  "name": "get_weather",
  "description": "Get the weather forecast for a city.",
  "input_schema": {
    "type": "object",
    "properties": { "city": { "type": "string" } },
    "required": ["city"]
  }
}
```

This schema describes an object with one string property, `city`, and marks it as required. When Claude calls the tool, the city arrives in the `input` of a `tool_use` block, so the planner's code reads a field instead of searching text.